On Monday Priya, Primary Owner of a publisher's Claude Enterprise organization, gave the editorial group Claude access to the shared drive. On Thursday half the editors report that Claude can't fetch a manuscript. Priya rechecks her settings, finds them correct, and looks for a way to finish the setup on their behalf.

By default she has none. The drive connector, Claude's link to that application, has passed her two gates, but the member gate is the last one. It controls whether each member has connected their own account, authorizing Claude to act as them. Only the member can do that, so the connector is granted yet unusable until each editor connects, and Priya can't guarantee it is live across the group. She can ask the editors to connect their accounts. Enterprise-managed authorization provisions access centrally instead, but only for connectors whose provider supports it.